A site reliability engineer at a ticketing startup wants to see what a completed on-call policy looks like before trying Anthropic's oncall-kit with her team. She finds one at `examples/run1-webshop/ONCALL.md` in the GitHub repository anthropics/oncall-kit. It is a standing on-call policy for `#checkout-oncall`, the checkout and payments channel of a made-up web shop, and a comment in the file marks it "FICTIONAL — example artifact."

She should read its thresholds, team handles such as `@risk-eng`, and dates as illustrations, not recommended values. The run's README explains the choice of a payments team: the example is deliberately not about CI, so it can show that the kit discovers a team's own failure classes rather than assuming CI's. The web shop ended up with `card-declines`, `webhook-lag` and `checkout-latency`.